**Q: Will students see the explanation of why each document was picked? I'd rather they didn't.**

They won't. In the social studies mapping of Anthropic's `k12-lesson-plan-creation` skill, each "Why this source" line is one sentence stored under a teacher-only key, such as `shared.source_a_rationale`, so that it never renders on the student page. Other teacher material is handled the same way. The Background-Knowledge Builder, the rationale for pairing the two sources, and the "Why chosen / Where to find it" notes live only in the `lesson_plan` document, where they are pulled in through their teacher-only keys.